# Retiring the identity of a decommissioned pipeline

Farid, a site reliability engineer at a travel company, has shut down an old deploy pipeline. Its machine identity still sits in the Claude Console organization, and his cleanup script, which uses an Admin API key, gets rejected when it tries to remove it.

The identity is a service account, a non-human organization member, and one that is no longer needed gets archived through the Admin API. All service account endpoints, archiving included, accept only the `org:admin` OAuth credential. An organization admin logs in with:

```
ant auth login --profile admin --scope org:admin
```

With the Python SDK (`anthropic>=1.1.0`) client constructed using `profile="admin"`, the call is:

```python
client.beta.organization.service_accounts.archive(service_account.id)
```

In a test script that creates an account and archives it seconds later, the call can briefly return 404, so catch `anthropic.NotFoundError` and retry.